**No "Project instructions" option in my /config, and AGENTS.md is ignored. Why?**

Claude Code hides that setting and reads only `CLAUDE.md` files in three situations:

* Your version is older than v2.1.277.
* You disabled the built-in plugin that reads `AGENTS.md` through `/plugin`.
* In some cases, this is your first session after upgrading from v2.1.276 or earlier. Claude picks up `AGENTS.md` from the next session on.

In any of these sessions you can still give Claude the file by importing it from a `CLAUDE.md` placed next to it:

```markdown
@AGENTS.md
```

Claude then reads `CLAUDE.md`, and the contents of `AGENTS.md` come in through the import.